Right after opening Outlook, a project coordinator named Rafael tries to wipe what Claude picked up about his email style. The add-in replies that some of it could not be deleted, and he files a help desk ticket.

The message has a specific cause in Claude for Outlook. When Rafael selected "Delete what Claude has learned about my writing" under "Writing style" in the settings, Office had not yet told the add-in which user was signed in. In that state the add-in cannot tell whether data stored under an earlier Office identity belongs to the current user. If that identity has data, the add-in leaves it in place and reports the partial deletion.

The fix is short. Rafael closes and reopens the add-in, then runs the deletion again.